Timings for a piano-practice coach swing from run to run, and the developer can't say whether trimming follow-up uploads helped. The coach uses a Claude API message thread, so calls after a conversation's first should send only new messages.

Request bytes vary far less than seconds do, which makes them a steady companion to the timing. A result for a thread reports three things together:

- Time to first token (TTFT) over the calls after each conversation's first, with failed continues and retries counted in.
- Request bytes per call, shown beside TTFT.
- The count of large requests after the first call.

The count matters because a continue that can't go on causes the whole conversation to be sent again, which is slower than no thread, and an SDK helper may do this with no error reaching the code.